**Q: When Claude.AI makes a spreadsheet or slide deck for me, what is it actually doing behind the scenes?**

It writes code. In its September 29, 2025 article "Building agents with the Claude Agent SDK," Anthropic said that file creation in Claude.AI, recently launched at the time, "relies entirely on code generation." Claude writes Python scripts, and those scripts create the Excel spreadsheets, PowerPoint presentations and Word documents.

Anthropic's stated reason is that code ensures consistent formatting and complex functionality that would be difficult to achieve any other way. The article used the feature as an example of what an agent can do when a task is expressed as code.